A contractor finishes a change to Anthropic's Java client library, runs the tests without starting any stand-in for the API, and sees everything pass. He is about to call the work done, but the total number of tests looks small.

That small number is the warning sign. Most tests in the anthropics/anthropic-sdk-java repository run against a mock server generated from the OpenAPI spec. CONTRIBUTING.md cautions that without a mock server "the suite does not merely fail — a large number of tests never run at all, so a green result is not meaningful." Its advice is to check that the count looks complete. The contractor reruns the suite with the script that starts a mock server for him, and looks at the count again:

```sh
$ ./scripts/test
```